Every conversation with Kwame's help-desk agent uses the same three ticket tools. He has been adding a keep-loaded flag to each definition separately and forgot it on the newest one, which ended up deferred.

In the TypeScript Agent SDK, `createSdkMcpServer()` creates an MCP server inside the application's own process, and it accepts `alwaysLoad` for the server as a whole. When the option is `true`, that server's tools stay in the initial prompt instead of being deferred behind tool search:

```typescript
import { createSdkMcpServer } from "@anthropic-ai/claude-agent-sdk";

const server = createSdkMcpServer({
  name: "tickets",
  tools: ticketTools, // definitions created with tool()
  alwaysLoad: true,
});
```

The server-level setting combines with the per-tool `alwaysLoad` that `tool()` accepts in its `extras` argument. Kwame uses the server option for his ticket tools and keeps the per-tool flag for single tools on his other servers.